**Q: Swap with no price on the outgoing leg, or an outgoing total of zero. What does the TRES Finance repricing skill do?**

It skips both kinds of transaction. The `tres-asc845-swap-reprice-skill` in the TRES Finance plugin for Claude Code reprices inflows (assets received) to match outflows (assets surrendered), so the outflow's fiat value is what gets carried over. When the outflow `fiatValue` is null, the skill has Claude skip the transaction and flag it. When the outflow total is $0, the transaction is skipped because there is nothing to propagate to the inflows. The skill calls the first case "Missing fiat values" and the second "Zero-value legs", and it specifies a flag only for the first.